Third-party LLM gateway products, the services an organization runs between Claude Code and its model provider, are not endorsed, maintained, or audited by Anthropic. Claude Code works with any of them that exposes a supported API format, but that compatibility isn't an Anthropic review of the product. Separately, Anthropic doesn't support routing Claude Code to non-Claude models, and this holds through any gateway, whichever product is chosen.